Knowing which pages to fix so that more visitors become leads is the stated purpose of three built-in tools on one website platform. Those tools are analytics, conversion optimization, and Answer Engine Optimization (AEO) visibility. They are part of Webflow, and the claim about what they show users comes from Webflow's listing on the Claude Marketplace.